The Checkout.com MCP, offered as the Checkout.com plugin in the Claude marketplace, covers both reference material and account data. On the reference side, its listing says users can explore Checkout.com's documentation and API schemas. On the account side, they can look up payment details, payment history, entities and processing channels in their Production account. The listing marks this Production account access as read-only.